Why would `/docs-old` be caught by a Claude Tag rule written for `/docs`? In a Bundle domain entry (an allow or block rule set through the beta, Claude Enterprise-only Claude Tag API), the text `/docs` is found wherever it appears in the path, so `/docs`, `/docs-old` and even `/private/docs/plan` all fit. Writing `^/docs/` narrows the rule to paths under `/docs/`, although the bare `/docs` then no longer matches. The leading `^` is what ties a `path_patterns` item to the beginning of the path.

```json
{"path_patterns": ["^/docs/"]}
```